**Q: Bedrock global vs. regional endpoints for Claude. What's the difference?**

Routing and price. Starting with Claude Sonnet 4.5, Claude Haiku 4.5 and Claude Opus 4.5, Amazon Bedrock gives you two endpoint types. A global endpoint routes requests dynamically to maximize availability. A regional endpoint guarantees that your data is routed through specific geographic regions.

Choose global when availability is the priority, and regional when you want guaranteed routing through a particular region. For these Claude 4.5 and later models, Bedrock's regional endpoints cost 10 percent more than its global endpoints.